Carlos, a data analyst, has a Claude Code mod that opens a pane, copies a query, and sends an alert when a long job ends. His test output lists `no implementation for` errors for all three actions.

That error means that the mod made a call and no stub answered it. Under `claude plugin test`, a stub is a function registered with `on`, named after the call without the `$.`, that answers in Claude Code's place. His mod calls `$.ui.open`, `$.ui.copy`, and `$.ui.notify`, and each resolves to its own shape:

```typescript
on('ui.open', () => ({ value: { isPlaced: true } }))
on('ui.copy', () => ({ value: { isCopied: true } }))
on('ui.notify', () => ({ value: { isSent: true, channel: 'terminal_bell' } }))
```

To check the alert's wording, he writes the `ui.notify` stub with the parameters `($, e)`: the text is `e.text` and the title is `e.title`.